Person-caused attestation activities for claude.ai Security posture, found in the Compliance API Activity Feed, record four details: the person's user ID, their email address at the time, and the IP address and user agent of the request. Any key that covers the organization and holds `read:compliance_activities` or `read:org_audit` can read them. The values are personal data, and copies you collect outlive the person's membership, so tell the people who attest before collection starts.